A doctoral student hears that AI is coming to the lab and wonders what the makers of research software are aiming for, and whether she has a place in their plans.

Benchling, the R&D platform for biotech that uses Claude in Amazon Bedrock, stated its vision in Anthropic's case study. Working with Anthropic and AWS, it aims to go beyond automating routine tasks and create AI systems that can design experiments, guide data collection and optimize protocols in real time. These are goals rather than features that the case study reports as launched. The stated intent is to amplify scientists' capabilities, not to replace scientists. Co-founder Ashu Singhal says of scientific use cases: "These are some of the hardest reasoning problems out there—and solving them will define the next generation of AI."